**Four misconceptions about reaching the Claude API from AWS with Workload Identity Federation**

Workload Identity Federation (WIF) lets an AWS workload trade an AWS-signed OIDC token for Claude API access. The beliefs below are each wrong.

**"Each compute service needs its own integration."** The AWS STS `GetWebIdentityToken` API runs on whatever ambient AWS credentials the workload already has, so one integration serves Lambda, EC2, ECS, and EKS. In every case the result is an OIDC token, signed by AWS, that asserts the caller's IAM identity.

**"The path with fewer steps is the one to standardize on."** The Kubernetes projected-token path available to EKS does involve less configuration, but it works only inside a pod. The STS path is the recommended one and functions wherever AWS credentials are present.

**"A new AWS account can issue these tokens right away."** An account-level flag named **Outbound web identity federation** starts out disabled. Until someone enables it, `GetWebIdentityToken` fails with `OutboundWebIdentityFederationDisabledException`. The switch is in the AWS console under **IAM > Account settings**, and Python's boto3 can set it as well:

```bash
python3 -c "import boto3; boto3.client('iam').enable_outbound_web_identity_federation()"
```

**"A wildcard role pattern is a sensible default."** A federation rule is the Anthropic resource that maps matching tokens to a service account, and its `subject_prefix` field is compared with the role ARN in the token. A value like `arn:aws:iam::123456789012:role/*` belongs there only if multiple IAM roles are supposed to share one Anthropic service account. In all other situations the rule names the exact ARN, such as `arn:aws:iam::123456789012:role/inference-worker`, and stays as specific as the workload permits.